**Where quality warnings appear in a connector submission**

Very short answers in a Claude Connectors Directory submission can draw a quality warning, and the review team receives such warnings together with the submission. An author sees them before sending the MCP connector in, on the same screen that displays all entered information for one last check. That screen in the developer portal is the Review and submit step.